**Q: My chronology has bracketed notes like VERIFY and CITE NEEDED scattered through it. What's the difference between them?**

The chronology skill in Anthropic's claude-for-legal litigation-legal plugin defines four inline markers in its working chronology template, and each signals a different kind of open item:

- `[VERIFY: ...]` marks a factual assertion, such as a date, attendees or content, that is not yet confirmed against the underlying document.
- `[UNCERTAIN: ...]` marks a legal characterization, for example whether an event establishes a regulatory trigger.
- `[CITE NEEDED: ...]` marks a missing Bates, exhibit or deposition page:line citation.
- `[SME VERIFY: ...]` marks a place where counsel's judgment is needed on privilege status or a borderline significance call.